A second or third agent in the same business unit should not need its foundations redesigned, in the view of Anthropic's forward deployed engineers; it should build on what the first project created. That first time, they typically design the components together with the use case, because abstract design is hard to get right. The reusable layer consists of a runtime for the agent, MCP servers linking it to the company's systems, and supporting infrastructure, and their playbook names it the agent platform.